When one long system prompt is shared across many raw HTTP calls to the Claude Messages API, prompt caching applies to it. The prompt is wrapped in a block with `"type": "text"`, the wording goes in `text`, and the block gains the marker `"cache_control": {"type": "ephemeral"}`. That block is then placed in an array, which becomes the value of `system` in the JSON body:

```json
"system": [{"type": "text", "text": "<large shared prompt...>", "cache_control": {"type": "ephemeral"}}]
```